Someone with black and white pictures stored in a MegaScenes library, such as a wedding shot, an old portrait, a family photo or a view of a place, can have them brought back to color through a Claude marketplace plugin. Its listing says the framing and the people in each picture stay unchanged in the color version. The plugin is called Colorize Photos.